**Block globally: effect on policy files that merge later**

**Block globally**, in the **Approve** row at **Organization settings > Claude Ship**, turns off Claude Approvals for the whole Claude organization, and Approvals stays off when a policy file merges later. Committing `.claude/approvals.yml` to a repository's default branch is how the pull request check is usually turned on, but it has no such effect while the block is in place. Clicking **Allow policy files** in the same row turns Approvals back on.